Some dashboards, reports and data tools display charts but provide no easy way to export the data behind them. Those numbers can still be retrieved for a Claude Cowork analysis by pointing Claude at the chart in the browser through Claude in Chrome. The extraction is not limited to what is labeled on the chart: Claude pulls out the underlying values as well.